**Proactive refinement of recent changes**

Recently modified code is the main scope for one agent in the Claude plugin marketplace on claude.com. After a developer changes some code, the agent turns to those changed sections proactively and applies targeted improvements to them, aiming for better clarity, consistency and maintainability with the original behavior preserved. This focus on recent edits, and the proactive way of handling them, is how the listing describes the Code Simplifier plugin.